Amazon Bedrock and Claude Platform on AWS handle inference data differently. On Bedrock, AWS is the data processor, Anthropic does not retain inference inputs or outputs, and Anthropic's Zero Data Retention (ZDR) program does not apply. On Claude Platform on AWS, Anthropic processes inference data as an independent data processor. One rule spans both platforms: the data retention requirement for Covered Models, a group of models with their own retention rule that includes Claude Opus 5.6.